**Q: I typed `/vim` in Claude Code after updating and it's gone. So vim mode was dropped from the product altogether, right?**

No, only the command went away. Claude Code 2.1.92 removed the `/vim` slash command, but vim mode itself stayed. From that release you toggle it through the configuration menu: run `/config` and go to Editor mode. The same release, 2.1.92, also removed the `/tag` command. For `/vim`, the changelog names `/config` → Editor mode as the way to switch vim mode on or off; for `/tag`, it simply lists the removal.